Nadia, a recruiter, typed the wrong start date in a Slack thread where Claude was drafting an onboarding schedule. She edited the message and assumed that the original wording was gone everywhere.

With Claude Tag, which is Claude working inside Slack channels, an edit does not erase anything from the session, the working run behind that thread. Each time someone edits a message, Claude receives a note showing what it said before the edit and what it says now. Both versions become part of the session's transcript, so editing doesn't remove the earlier text from what Anthropic stores.

Nadia should expect the wrong date and the right one both to be in that transcript. Since edits reach Claude only as notes, the way to get the schedule changed is a new reply in the thread stating the correct date.